**A vineyard's irrigation script pasted in as text**

To help `claude-fable-5-1` plan watering for a vineyard, a developer pasted a water-balance script and several soil tables straight into the prompt. The result is one long block of text, while the estate's real process is a folder of files that seasonal staff read and run.

Agent Skills let that folder stay a folder. They provide capabilities beyond what prompts alone allow because Claude operates in a virtual machine (VM) with filesystem access. In that environment a Skill exists as a directory holding instructions, executable code, and reference materials, organized like the onboarding guide one would create for a new team member.

For the vineyard, the directory holds the watering procedure as instructions, the water-balance script as executable code, and the soil tables as reference materials. `claude-fable-5-1`, a supported model, runs the bundled script using bash.